Developers looking for a minimal containerized starting point will not find it in the computer-use-best-practices quickstart, which is macOS-only and treats containerized variants as out of scope. Two other projects in anthropics/claude-quickstarts fill that role. For Docker plus an X11 desktop there is the Computer Use Demo, and for a browser-only setup built on Docker plus Playwright there is the Browser Use Demo.